Marcus administers the tools for a mobile game studio whose code lives on GitHub.com. The security engineer wants three of the studio's forty repositories checked for vulnerabilities and has asked him whether she should create an access token and send it over.

With Claude Security, which is in beta for Claude Enterprise plans, GitHub access is granted through an app. For repositories on GitHub.com or GitHub Enterprise Server, an owner installs the Claude GitHub App, found at github.com/apps/claude, and grants it access to the repositories to be scanned. As an owner, Marcus installs the app and grants it those three repositories.

The auth token route is the method for other Git providers, such as GitLab, Azure DevOps and Bitbucket. Had the studio used GitHub Enterprise Server, its instance would also need to allow inbound traffic from the Outbound IP addresses list.